Token counting is a supported Claude feature on Amazon Bedrock's `bedrock-runtime` endpoint, though only for select models. The count comes from `CountTokens`, an API that belongs to Amazon Bedrock, and you call it with an AWS SDK. Confirm that your model is among the supported ones before relying on it, since availability on this endpoint does not extend to every Claude model.